**When neither candidate deserves to win**

Sometimes the baseline's answer and the new version's answer are equally good, and sometimes both are poor. A judge restricted to "A" or "B" must name a winner anyway, so an eval of a Claude app should offer the verdicts `tie` and `both_bad` too. The assignment of outputs to positions A and B should be shuffled per case, and the judge's system prompt should mark the two outputs as untrusted data, never as commands. Together these are the three defaults for pairwise blind comparison.